The migration checklist for a karaoke app's song-recommendation bot lists a new hostname and new model names. Beside "credentials" someone has written "keep as is," because the bot authenticates to Amazon Bedrock with a single secret string stored in an environment variable.

That line needs correcting. The stored secret is an Amazon Bedrock API key, the kind of key used with both `bedrock-mantle` and `bedrock-runtime`. Claude Platform on AWS, the Anthropic-operated platform accessed through an AWS account, has its own key type. An integration that authenticates by key needs two things when it migrates: a new Claude Platform on AWS API key, and the IAM permissions to use that key. The checklist should carry both items, since obtaining the key covers only half of the requirement.

This step concerns key-based integrations only. AWS IAM with SigV4 request signing remains an available authentication method on Claude Platform on AWS.